**Our routing service keeps a hand-edited config of what each Claude model supports. Is there a way to get that for Claude Sonnet 5 from code?**

Yes, the Models API exists for this kind of lookup. It lets you query the limits and capabilities of Claude Sonnet 5 programmatically, so your service can ask for them instead of depending on values someone typed into a file. The model you want information about has the ID `claude-sonnet-5` on the Claude API. For a router like yours, that means the step that decides what Claude Sonnet 5 can handle can draw on the Models API.